**`managed-agents-2026-04-01` and `mcp-tunnels-2026-06-22`**

`managed-agents-2026-04-01` is the `anthropic-beta` value required on every request to the Claude Managed Agents endpoints `/v1/agents`, `/v1/sessions` and `/v1/environments`. `mcp-tunnels-2026-06-22` plays the same role for the MCP tunnels endpoint, `/v1/tunnels`. Both belong to beta APIs on the Claude API. Calls made through the SDK's `client.beta` namespace get the values automatically, and only raw HTTP requests need them added, for example:

```http
anthropic-beta: managed-agents-2026-04-01
```